The four tiers of Anthropic's `diligence-grid` template differ in tools and in exposure to untrusted data-room documents. `doc-reader` has `Read` and `Grep` plus read connectors to Box, Google Drive and iManage, while `extractor` has `Read` and `Grep` with no connectors; both touch untrusted documents read-only and return length-capped, schema-validated JSON. The `normalizer`/orchestrator has `Read`, `Grep`, `Glob` and `Agent`, no connectors apart from optional read-only Definely, and sees only structured data. `grid-writer` has `Read` and `Write`, no connectors, and does not touch untrusted documents.